**Q: On my Windows machine only `python` works, and `python3` sends me to the Store. Can I still use /math-proof:siege?**

Yes, provided `python` is version 3.7 or later. The siege skill of the math-proof plugin for Claude Code needs Python 3.7 or later on the PATH, as python3 or python, to run its bookkeeping script ledger.py. It tries python3 first. If that fails, including the Windows reply that Python "was not found" and can be installed from the Store, the skill retries with `python` and uses it from then on. If that also fails, Claude is told to quote the command and the shell's reply, state the Python requirement, say the same line will work once that is fixed, and stop.